Customizing the verbs on Claude Code's in-progress spinner involves a choice between mixing your words in with the built-in ones and showing nothing but your own. Mixing is the `"append"` mode, and showing only yours is the `"replace"` mode. Replacing with an empty list does not blank the spinner, because Claude Code then keeps its built-in verbs. Both the `mode` and the `verbs` array of strings belong inside the `spinnerVerbs` object in a settings file, as in this example that mixes in "Pondering" and "Crafting":

```json
{"spinnerVerbs": {"mode": "append", "verbs": ["Pondering", "Crafting"]}}
```